`Bucket` is the field in the anthropics/k12-teacher-skills rubric CSVs that records a criterion's top-level category. It takes one of four values: `P` for Pedagogy, `R` for Rigor, `O` for Output/Formatting, or `M` for Model Scaffolding. These rubrics, developed by Learning Commons and Anthropic, benchmark AI-generated K-12 classroom materials, and all of their criteria fall into one of the four buckets.